A florist planning an online business has read that founders now direct AI helpers that do real work on a computer, and she wants to know what such a helper can actually do. Anthropic's "The founder's playbook: Building an AI-native startup" calls these helpers agents and gives a short definition. Agents, it says, are specialized AI assistants that can read files, run commands, execute code and even browse the web. The definition matters to the playbook's larger argument, which is that the founder of an AI-native startup becomes much more an orchestrator of agents than an individual contributor. When the florist sees the word "agent" in Anthropic's playbook, it refers to an assistant with those four abilities: reading files, running commands, executing code and browsing the web.